Guaranteed data routing for Claude Sonnet 4.5 and later models on Amazon Bedrock comes from regional endpoints, whereas dynamic routing on that platform comes from global endpoints. A developer looking for a multi-region endpoint, alongside global and regional choices, finds that set of three on Claude Models on Google Cloud (Google managed).